After a question goes to Zoom AI Companion, a Windows Meeting SDK app can read four things from the reply: the query ID, the question text, the answer text and a timestamp. The first three are `const zchar_t*` values and the timestamp is a `time_t`. In the partner-built Zoom plugin's example, the question getter is written without the "e" as `GetQustionContent()`. All four getters belong to `IMeetingAICompanionQueryItem`, the object handed to the `onReceiveQueryAnswer` callback.

```cpp
const zchar_t* queryId = pQueryItem->GetQueryID();
const zchar_t* question = pQueryItem->GetQustionContent();
const zchar_t* answer = pQueryItem->GetAnswerContent();
time_t timestamp = pQueryItem->GetTimeStamp();
```